**Is the feature that lets a managed agent keep talking during slow tool calls generally available anywhere yet?**

No. You're describing async tools in Claude Managed Agents, which let the agent keep working and respond to your messages while its tool calls run. The feature is offered on three platforms, and it has beta status on every one of them:

- the Claude API
- Claude Models on Google Cloud (Anthropic managed)
- Claude Platform on AWS

Moving from one platform to another won't get you a non-beta version. Support is also limited to select models, and Claude Platform on AWS lists fewer of them than the other two platforms do.